**Q: What does Legora's CEO mean when he talks about tides and boats?**

A: The tide stands for the progress that new AI models bring, and the boats are what Legora builds on top of it. Max Junestrand, co-founder and CEO of the legal AI company, is making a strategic bet that every new model release "raises the tide" significantly, in an industry where earlier technology changes introduced only incremental ways of working. On Anthropic's Problem Solvers page he puts it this way: "We're thinking a lot about how to build the boats on top of that rising tide so that our system gets better with every new model released." Anthropic describes Legora's motivation as building boats for everyone else.